`pushMessages()` and `setMessagesParams()` are the two setters on the PHP SDK's tool runner, a beta helper that manages the tool-calling loop for the Claude API. A call to either one from inside the loop tells the runner to skip its automatic append, the step that adds the assistant message and tool results to the history. The conversation then continues from the state you set. Reading that state is the job of `getParams()`.

```php
$current = $runner->getParams()['maxTokens'];        // read
$runner->setMessagesParams(['maxTokens' => 2048]);   // modify; skips the append
```